**Calling the Admin API from CI**

*Can I just script `ant auth login` in our pipeline to get org admin access to Anthropic's Admin API?*

No, interactive login is not for automated workloads. Use workload identity federation, where the job presents a JWT and the SDK or `ant` CLI exchanges it for an access token. The setup has two parts:

- a service account whose `organization_role` is `admin`
- a federation rule with `oauth_scope: org:admin` that targets that service account

Although the Admin API has endpoints for creating federation rules, this particular rule has to be created by a human in the Claude Console, so plan for a manual step. After that, the pipeline points the client at the rule through the federation environment variables, such as `ANTHROPIC_FEDERATION_RULE_ID`.